A draft email sits in a jewelry maker's outbox, asking designers to open up their private claude.ai projects so that a script can attach collection codes. The developer can discard it.

The codes are project tags, labels that reports use to group Claude Enterprise usage and cost. An Enterprise Admin API key used with the project tag endpoints reaches further than a person does: it reads and sets tags on private projects too. The primary owner creates the key in the organization that holds the projects, with `read:project_tags` for `GET` requests and `write:project_tags` for `POST` requests.

Anyone using the script therefore acts on private projects' tags as well, which is worth planning for before sharing it. The reach has limits: projects protected with trusted devices, among others, return a `404` error. The Admin API for project tags is in beta for eligible Claude Enterprise organizations.